**`predefined_agents` holds a fixed version of each listed agent**

`predefined_agents`, found under `subagents` or `workflows` in an agent's `multiagent` block, references other agents at specific versions. In Claude Managed Agents (beta), updating one of the listed agents changes nothing in the agent that lists it, which keeps referencing the same version as before. To delegate to the newer version, update the listing agent so that its list references that new version.